`service_tier` is an optional body parameter of the Claude Messages API (`POST /v1/messages`). It determines whether a request uses priority capacity, if that is available, or standard capacity. Anthropic offers different levels of service for API requests, and this parameter accepts two strings: `"auto"` and `"standard_only"`. A request-body fragment with the first value:

```json
{"service_tier": "auto"}
```